During long agentic traces (extended runs in which the model works as an agent), Claude Opus 4.8 provides more regular, higher-quality updates to the user. That makes scaffolding which forces interim status messages worth trying to remove. A typical line of this kind is:

```text
After every 3 tool calls, summarize progress
```

If the length or contents of the model's updates turn out to be poorly calibrated to your use case, describe explicitly in the prompt what the updates should look like, and provide examples.